A board game publisher's script crashes while building a record key from a timestamp, because the result it is handling has `attestation` set to `null`.

The Claude Compliance API's daily Security posture check, which compares stored Activity Feed activities with Security posture endpoint results, needs no timestamp here. Placeholders (stand-ins for what one side lacks) for three decision table rows are keyed on the control alone:

- Row 9: stored `accepted_risk`, `attestation` `null`, and `status` `passed`, `matches_profile`, or `exceeds_baseline`.
- Row 11: your store lacks an attestation as Failed (`control_failed`).
- Row 15: `attestation` `null`, most likely cleared.

While such a placeholder is unresolved, flag nothing more for that control. Resolve it when a newer activity arrives, when the attestation shows, or when two runs in a row fit another row. Only row 10 placeholders (attestation shown, activity missing) add `attested_at` to the key.